The Claude web search tool has returned richer SEC filing data since May 18, 2026. The improvement makes it easier to ground financial work in primary sources with citations. Financial research agents, earnings analysis, and due-diligence workflows are the kinds of application that benefit from the richer filing data.